nf-core/sarek's germline callers, as listed in the version 3.7.1 reference of Anthropic's Bio-Research plugin, are four values for the `--tools` parameter:

- `haplotypecaller`: GATK HaplotypeCaller
- `freebayes`: FreeBayes
- `deepvariant`: DeepVariant, with a GPU optional
- `strelka`: Strelka2 germline

DeepVariant comes with one troubleshooting note. Running it on a GPU requires that the NVIDIA Docker runtime be configured.